A game studio's build engineer, Tendai, wrote an internal MCP server with a tool that lists the project's entire file tree. When a colleague asks Claude Code where an asset lives, the conversation shows only a reference to a file on disk, and Claude has to read that file before answering.

That is the default behavior. A successful MCP tool result longer than 50,000 characters is persisted to disk, and Claude Code puts a file reference in the conversation in its place.

Full file trees and database schemas are the kind of output that is large by nature yet needed, and the `anthropic/maxResultSizeChars` annotation exists for them. Tendai sets it under `_meta` in the tool's `tools/list` response entry, choosing a character count above the tree's length and no higher than the 500,000-character ceiling.